**Delivering, holding, or discarding messages from other Claude Code sessions**

A message that arrives at a Claude Code session from another session, for example through `SendMessage`, can meet three fates: it reaches Claude, it produces only a notice and stays undelivered, or it is thrown away. Left alone, Claude Code picks an outcome message by message. To fix the outcome yourself, set the string `"accept"` for delivery, `"hold"` for the notice, or `"refuse"` for discarding as the value of the `crossSessionInbound` settings key.